Several techniques make a question difficult for an LLM working through an MCP server's tools. A project can be identified by its purpose rather than its name. The final lookup can be placed behind several searches and comparisons, such as finding the highest annual contract value before reading an account's industry. A question can also demand filters on date, priority and status, grouping with rate calculations, timestamp interpretation, and pagination over many records. All of these appear in the example good questions of the evaluation guide in Anthropic's mcp-builder skill, in the anthropics/skills repository.